**Recommended video quality by view type in Zoom Web SDKs**

The HD Video Resolution guide in the partner-built Zoom plugin (Anthropic's knowledge-work-plugins repository) recommends a video quality for each view type. In Speaker View, the active speaker gets 720p or 1080p and other participants get 180p. In a 3×3 gallery, everyone is shown at 360p. In a 5×5 gallery, everyone is shown at 180p, and small thumbnails also use 180p.